An administrator named Felix runs one server for a game studio. It shares everyday design notes along with the plot of an unannounced sequel that only the writers are meant to read. At present, any connected AI client gets whatever it asks for.

The Model Context Protocol (MCP) specification, version 2026-07-28, recommends two security measures for resources, the data that a server shares with clients under unique URIs. Access controls SHOULD be implemented for sensitive resources, and resource permissions SHOULD be checked before operations. Both are SHOULD-level recommendations, separate from mandatory rules such as validating all resource URIs.

Felix puts access controls on the sequel documents and has the server check permissions before it performs a read. He can also narrow the listing: the set returned by `resources/list` MAY vary by the authorization presented on the request, for example by returning only the resources that the caller's granted scopes permit.